**Matching a month of bank lines against the books**

Every month Rosa, who keeps the books for a small landscaping company, puts the bank's export on one half of her screen and the ledger on the other, then ticks off matching lines by hand. The lines that don't match go on a sticky note.

Claude Cowork, a workspace in Claude, fits this job. Rosa hands Cowork her bank exports and ledger files. It matches the transactions across those sources, flags the discrepancies, and outputs an annotated reconciliation report.

Her request can be short: "Reconcile my checking account export against my ledger file and flag anything that doesn't line up." Claude does the cross-referencing. Rosa's part is to review the matches in the report, ask for refinements where needed, and export the result when she is ready.